**No tokens section where a colleague has one**

Comparing screens with a colleague, an IT contractor for a chain of climbing gyms finds that her tunnel's page in claude.ai has no **Connect tokens** section. She has been asked to deploy a settings change to this Claude Enterprise MCP tunnel today.

The missing section marks a research preview tunnel. Any one of these signs on the tunnel's page identifies one:

- a **Beta** badge
- a **Beta token**
- no **Connect tokens** section

For such a tunnel, the "Upgrading from research preview" guidance comes first, before any change is deployed.

A similar ordering applies when the task is a new release rather than an edited setting. That work begins with the "Upgrade to a new release" procedure, which verifies and prepares the release and only then hands over to the deploy steps.